**Q: Agent or workflow? Does the Claude Vertex AI course help with that, and how long is the quiz on it?**

The "Agents and workflows" module of the Claude Academy course "Claude with Google Cloud's Vertex AI" includes a lesson titled "Workflows vs agents". Before it, the module covers three kinds of workflow (parallelization, chaining and routing), then agents and tools, and environment inspection. "Workflows vs agents" is the last lesson ahead of the quiz on agents and workflows, which is listed at 5 minutes and is quiz 8 of the course's 9. The final assessment quiz comes directly after it.